`CMA_agent_security_review.ipynb` is a Claude Managed Agents cookbook that builds a review system for finished agent sessions. The reader describes each agent's limits, then turns logs into transcripts; the logs can come from Managed Agents, the Messages API or the Agent SDK. Claude reviews each session in a dynamic workflow, and the result is a ranked report with quoted evidence.